Before a tricky migration, Hana, a freelance web developer, wants Claude Code to think through an approach with her instead of starting on edits. A colleague told her there is a keyboard shortcut for this. She pressed Shift+Tab once, landed in something called acceptEdits, and assumed she had the wrong keys.

The keys were right, but she stopped one press short. In Claude Code, Shift+Tab cycles through modes. The first press enters acceptEdits mode, and the second press brings her into plan mode, the mode for scoping a task and reviewing a plan before the work starts. Hana presses Shift+Tab twice and then asks for a plan, adding "Don't change anything yet." Plan mode is recommended first for any task that touches more than a couple of files, and her migration touches many.